A program manager finds that status conversations wander because everyone remembers a different version of the plan. Nobody can say when a deadline moved.

The Claude Code team relies on a tracker kept as a living artifact, meaning something Claude makes that is maintained and referenced often. Kevin Martin describes the habits in his December 16, 2026 claude.com article. When the team discusses where a project or program stands, it points to the tracker. People refer to action items by number, and every weekly recap links back to it.

Two practices keep the tracker useful. Routines in Claude Tag keep it up to date, a routine being a task Claude runs on a schedule. The team also logs each change, which gives it a history of how things shift over time and speaks to the program manager's question about the deadline.